Two days into a new job, a paralegal runs a review of a vendor's master services agreement without saying what kind of result she wants. She wonders what she will get and where it belongs afterward.

She is using the commercial-legal plugin from Anthropic's claude-for-legal repository. Its vendor-agreement-review skill makes the full review memo the default output, so that is what she receives when she asks for nothing else. The memo lists each deviation from the team's playbook with a severity, a business-impact explanation, a proposed fix and, where needed, an escalation call.

The memo has two possible homes. One is the record in the team's contract lifecycle management (CLM) system. The other is the Drive folder named in the house-style section of the team's practice profile, which is this file:

```
~/.claude/plugins/config/claude-for-legal/commercial-legal/CLAUDE.md
```